**`grade_syntax`**

`grade_syntax(output, test_case)` is the Python function in the Claude Academy course "Claude with Google Cloud's Vertex AI" that picks a syntax validator for a model's output. It reads the test case's `format` field: `"json"` leads to `validate_json`, `"python"` leads to `validate_python`, and anything else falls through to `validate_regex`. Each validator returns 10 for output that parses and 0 otherwise.

```python
def grade_syntax(output, test_case):
    if test_case["format"] == "json":
        return validate_json(output)
    if test_case["format"] == "python":
        return validate_python(output)
    return validate_regex(output)
```